A mobile developer wants to chart something from Prometheus but doesn't know which metrics exist. He has a Grafana token and would like to browse through Grafana.

The Grafana HTTP API can pass calls through to a datasource, meaning a backend such as Prometheus that is registered in Grafana. The grafana-api skill reference in Anthropic's claude-tag-plugins repository describes `GET/POST /api/datasources/uid/{uid}/resources/{path}` as making proxied calls to the datasource's own API. For Prometheus it names three paths:

```
/api/datasources/uid/{uid}/resources/api/v1/metadata
/api/datasources/uid/{uid}/resources/api/v1/label/__name__/values
/api/datasources/uid/{uid}/resources/api/v1/series
```

Everything after `resources/` is the `{path}` part and belongs to Prometheus's API, while `{uid}` identifies the datasource. He finds that `uid` with `GET /api/datasources`, which needs datasource read permission, and sends the requests to `${GRAFANA_URL}` with his bearer token.